Prefixes under `safeguards-data/` get no separate treatment in an Amazon S3 bucket used as customer-owned storage for Enterprise Frontier Safeguards (EFS, beta). When a bucket uses `safeguards-data/`, the rules on what removes data and what protects object versions carry over to the same prefixes beneath it. For example, `slab/` under `safeguards-data/` follows the rules for top-level `slab/`, and `media/` under it follows the rules for top-level `media/`.